`/process-doc`, the skill in Anthropic's Operations plugin that documents a business process as a standard operating procedure (SOP), has instructions for when a project tracker connector is connected. The placeholder `~~project tracker` stands for that tool. With it connected, the skill tells Claude to link the process to related projects and workflows and to create tasks for process improvement action items.